Before a team lets its regulatory monitoring agent prepend a work-product header, the general counsel (GC) should verify the wording, according to Anthropic's README for the template. The header text is drawn from the team's own configuration rather than from the cookbook. The instruction to add it comes from the headless append in `agent.yaml`, a file of Reg Monitor (`reg-monitor`), the Managed Agent template in the claude-for-legal repository.